**Timeline of a Business Pulse Run, from Request to Close**

This sequence traces what the business-pulse skill, from Anthropic's small-business plugin in the anthropics/knowledge-work-plugins repository, has Claude do when an owner asks for a pulse, its one-page business snapshot.

**The request arrives.** The owner may want a narrower cut. "Financial check" or "just cash" restricts the pulse to Cash & Finance and accounts receivable (AR) risks. "Deals check" or "pipeline only" restricts it to Pipeline and stalled-deal risks. "Anything urgent" or "watch list" drops the metric sections and keeps the Watch List with all risks. "Quick snapshot before a call" keeps just the TL;DR and #1 Priority.

**The pulse is delivered.** Claude presents it in chat and adds a full pulse page beside it, never in place of it. The `Output preference` in the owner's `## Business context` block decides the format. A visual HTML artifact is the default and is also the choice for "best for skill," since a pulse is scanned rather than filed. Claude never defaults to a markdown file.

**Export is offered once.** Claude asks whether to save a copy to the owner's drive, using the Files connector if available. It may also ask, "Should I post this to your Slack?" That post goes out only when Slack is connected and the owner confirms, as Slack write requires explicit approval. A yes is acted on, and a no or a non-answer is not followed by a second ask.

**The run closes.** One line states what the pulse covered, followed by no more than three next-step offers. "Who owes me money" runs `invoice-chase` and suits a red flag on cash or AR. "Is my marketing working" runs `growth-pulse` when growth questions dominate. "Monday brief" runs `/monday-brief` every week. Offers the owner turned down earlier in the session stay off the list.